JIT (just-in-time) and SCIM provisioning apply group-based role changes differently in a Claude or Claude Console organization. With JIT, the user needs to log out and log back in before the new role takes effect. With SCIM, an administrator clicks "Sync" to prompt an immediate sync, or waits for the automatic sync cycle. JIT is available for Team, Enterprise and Console organizations, while SCIM is limited to Enterprise and Console organizations.